**No parameter is needed to list API keys**

A request for an organization's Claude API keys is valid with an empty query string, because every query parameter on that beta endpoint is optional. Narrowing or paging the results is a matter of adding only what is needed: `status`, `workspace_id`, `key_types[]`, `principal_ids[]` or `created_by_user_id` as filters, and `limit`, `after_id` or `before_id` for pagination. Those eight names are the complete set for List API Keys, `GET /v1/organizations/api_keys`.

```bash
curl https://api.anthropic.com/v1/organizations/api_keys \
    -H 'anthropic-version: 2026-10-21' \
    -H "Authorization: Bearer $ANTHROPIC_API_KEY"
```